**What actually uses up the certificate authority slots on a Claude Enterprise MCP tunnel? Is it per pod, per server, per cluster?**

The unit to count is an install that has a setup token. An install is one deployment of the tunnel stack on a cluster or host, and each one with a setup token adds a certificate authority (CA) to the tunnel. The tunnel holds two CAs at most.

Some installs add nothing to that count. On Docker Compose, an added host uses the server certificate and CA of the first host, and you don't run setup on it. So a first host that was set up with a setup token, plus one added host, accounts for a single CA.